A rotation student has a folder of binder shapes with no amino acid sequences yet, and he needs to assign sequences without altering the target protein. Step 2 of binder-gauntlet, in Anthropic's `anthropics/life-sciences` repository, is sequence design, a light GPU step. Its input is `backbones/<batch>/`. He runs ProteinMPNN or SolubleMPNN, both from the LigandMPNN code base, over the whole batch folder, with the target chain fixed and a few sequences per backbone. The run writes `sequences/<batch>.fasta` plus a table mapping sequence id to backbone, which shows the backbone each sequence came from. The step typically takes seconds to a few minutes per batch. That is cheap enough to share a run with step 1, backbone generation, so he can chain the two. The exact command comes from his own `TOOLS.md`.